**RFC 8414, OpenID Connect and RFC 9728 metadata: who serves which**

RFC 8414 or OpenID Connect metadata belongs on the authorization server, and RFC 9728 metadata belongs on the MCP server. Both documents are needed so that a self-hosted Claude Managed Agents deployment can use workload authorization grants, the signed JWTs it trades for access tokens. Neither may be served through a redirect. The MCP server's document has to be available at the well-known address and also at any `resource_metadata` address that the server gives in its `401` answer.